Months ago, DevOps engineer Chiara blocked shell commands from reading a credentials file through her personal configuration. Today her deployment agent cannot reach that file, even though her script loads project settings only.

The block persists by design in the Claude Agent SDK. When the command sandbox runs, Claude Code applies the `sandbox.credentials` `deny` entries from `~/.claude/settings.json` and keeps the `credentials.files` `mask` entries as restrictions. It does so even when `settingSources` (`setting_sources` in Python) excludes the `"user"` source that normally loads that file. Claude Code uses these entries only to narrow what sandboxed commands can access.

Changing the list of sources will therefore not lift the restriction. If Chiara wants sandboxed commands to reach the file, she removes the relevant entries from `~/.claude/settings.json`.